**Q: The MCP spec says "should" in some places and "SHOULD" in others. Just inconsistent formatting, right?**

No, the capitalization carries meaning. In the Model Context Protocol (MCP) specification, version 2026-07-28, a fixed set of key words is interpreted as described in BCP 14, which covers RFC 2119 and RFC 8174. The set is "MUST", "MUST NOT", "REQUIRED", "SHALL", "SHALL NOT", "SHOULD", "SHOULD NOT", "RECOMMENDED", "NOT RECOMMENDED", "MAY" and "OPTIONAL".

That interpretation applies when, and only when, a word appears in all capitals. An uppercase "SHOULD" therefore takes its BCP 14 meaning, and a lowercase "should" does not.